Developers used to client tools may expect to supply a result before a stalled turn moves on, but the Messages API's beta advisor tool needs none. When the executor model's consultation with the advisor model is still waiting, you add no `tool_result` block and no new user message. What must survive is the advisor's `server_tool_use` block inside the assistant message that you append. The next response performs the consultation and continues the executor's work. Repeat the procedure each time the turn stops this way, which the response marks with `stop_reason: "pause_turn"`.